Each quarter, a finance business partner at an insurance company bills Claude costs back to claims, underwriting and IT. Her current method is to export every user's spend, look up each person's department and sum the rows in a spreadsheet.

The Claude Enterprise Analytics API removes that step. Grouping its cost report by RBAC group, meaning the role-based access control groups the admin has set up, gives per-department spend for chargeback without exporting per-user rows. It works when those groups mirror the departments being charged.

Each request covers at most 31 days, so a quarterly chargeback takes several calls. Cost data can be revised until seven days after the end of the month it belongs to, so she queries each month for final totals only after that window closes.